**Q: Say my team learns a lot while building one agent in Cresta Conductor. Can we carry those lessons into the next build somehow?**

A: You can. Conductor helps builders turn what they learned from an agent build into a reusable memory artifact, which captures patterns, business rules, and evaluation approaches. A builder can share that artifact with the rest of the team as a skill, so colleagues build from the same proven practices. This is part of why Conductor is described as a self-improving meta-agent, meaning an agent that helps build other agents. Learning continues after launch as well: production interactions, workflow outcomes, and feedback become new signals for the next improvement.